**Keeping tenants' settings and memory apart**

A service that runs Claude Agent SDK sessions for several tenants can isolate each one's settings and memory through session options. The working directory determines which project's settings and hooks load and which project owns a stored session, and that is `cwd`. Process environment variables come from `env`, which Python merges over the inherited environment. The filesystem settings that load are listed in `setting_sources` (`settingSources` in TypeScript). This Python example sets all three:

```python
options = ClaudeAgentOptions(
    setting_sources=[],
    env={"ANTHROPIC_BASE_URL": "https://gateway.example.com"},
    cwd="/path/to/repo",
)
```